The liveness probe on Kofi's Claude Code runner stayed green all morning, yet no sessions were being picked up. The probe hits `/healthz`, which returns `200 OK` whenever the process is alive, whatever the poll loop is doing.

The Claude Code self-hosted runner, which executes cloud sessions on your hosts (self-hosted environments are in public beta on Team and Enterprise plans), has two Prometheus series for polling trouble. Kofi alerts on both:

```
claude_code_self_hosted_runner_last_poll_age_seconds > 60
rate(claude_code_self_hosted_runner_poll_errors_total[5m]) > 0
```

The first is the number of seconds since the last successful poll. The second is a cumulative count of PollWork failures, split by the `error_kind` label into `transport`, `timeout`, `5xx`, `429`, and `4xx`. All five of those series exist from process start, and the label shows Kofi which kind of failure is occurring.